A Claude Code spend limit message, such as `You've hit your monthly spend limit`, also gives a reset time when one of your plan's usage windows is what ran out. An example of the added text is `· your session limit resets 3:45pm`. Access returns at that time without anyone raising the spend limit, so you can wait for it. Run `/usage` to see your plan's windows and when each one resets.